**Limiting what an SDK agent can touch**

*I'm new to the Claude Agent SDK and a little nervous about letting an agent run by itself on my code. Is there a proper way to restrict it?*

Yes: use permissions. When you want tighter control over what a Claude Agent SDK agent can do, permissions are how you lock down its access to tools. Tools are how Claude takes action in the agent loop, with examples including `Read`, `Edit`, `Bash`, `Glob` and `Grep`.

Keep one detail in mind when configuring this. Listing a tool in `allowed_tools` (Python) or `allowedTools` (TypeScript) auto-approves it, so it runs with no prompting. Permissions also pair with hooks, which are callbacks that can audit, block, or transform tool calls before they execute.